**What has to be in place before production traffic moves**

Production traffic should reach a migrated agent only after a test session has run. Five pieces come before that test. The agent needs an environment with suitable networking and runtimes, and an agent definition carrying its system prompt and tool selection. A session plus its streamed events stands in for the old loop. Local files go up through the Files API and are mounted as `resources`, and your event loop answers `agent.custom_tool_use` events with your custom tool handlers. Together these steps form the migration checklist for Claude Managed Agents (beta).